**When a group's pooled budget runs out on a gateway**

Once the pooled budget of a group on a Claude apps gateway is used up, a Claude Code user in that group has two options. One is asking the organization's admins for an increase. The other is trying again after the reset given in the message, for example November 1 at 00:00 UTC. The gateway message that signals this begins `This request exceeds your group's budget`.